# Stateless requests in MCP revision 2026-07-28

The Model Context Protocol (MCP) specification revision 2026-07-28 came directly after revision 2025-11-25, and two of its major changes took connection state out of the protocol.

The first change concerned the opening handshake. Revision 2026-07-28 dropped the `initialize`/`notifications/initialized` exchange and so made MCP stateless (SEP-2575). The protocol version and the client's capabilities now travel with every request, in the `_meta` field, under the keys `io.modelcontextprotocol/protocolVersion` and `io.modelcontextprotocol/clientCapabilities`. When the versions do not match, the request returns `UnsupportedProtocolVersionError`.

Identity moved to the individual message as well. A client SHOULD say who it is on each request with `io.modelcontextprotocol/clientInfo`, and a server SHOULD say who it is in the `_meta` of each result with `io.modelcontextprotocol/serverInfo`. Both of these are SHOULD-level rules, not MUST-level ones.

The second change concerned the Streamable HTTP transport. The revision removed protocol-level sessions from it, together with the `Mcp-Session-Id` header (SEP-2567). One consequence is visible in the list endpoints: `tools/list`, `resources/list` and `prompts/list` no longer give answers that vary from one connection to another.

Some servers still have to relate one call to a later one. With sessions gone, such a server mints an explicit handle, meaning a value that the server itself creates, and the handle is passed as an ordinary tool argument. The link between calls is therefore visible in the tool's arguments and is not carried by a transport header.